An admin who wants one role in Claude Enterprise to have its own set of models, a ceiling on effort for each model, or its own starting model and effort level makes those changes in the role itself. The path is Organization settings > Roles, then the role, then its Models tab. The effort cap and the role's default model are optional, and the tab also carries the switch labeled "Always start with the default model and effort level." For settings meant for everyone across the org, go to Organization settings > Models instead.